A 409 response to an agent update in Claude Managed Agents (beta) is what a version mismatch looks like. Say a script reads an agent at version 3 and sends that number with its edit, but the agent's version no longer matches: the conflict is reported with a 409. This check, optimistic concurrency, runs only when the caller asks for it. Leaving the number out overwrites unconditionally, last write wins. The opt-in is the optional `version` field (>= 1) on UpdateAgent, `POST /v1/agents/{agent_id}`.